# Three ways a compaction test passes while proving nothing

A test that thinking survives Claude API compaction (beta) can go green for the wrong reason. The test is meant to show that thinking blocks in kept turns, the turns left after the compaction block, still pass the prefix check that models with preserved thinking run on returned thinking. Each false pass below has a specific cure.

**1. The assertion looks at the compaction response.** That response reports nothing about whether kept thinking holds. Send one more request after the swap, with `thinking.block_binding.prefix_mismatch_behavior` set to `"error"` and the `thinking-binding-controls-2026-08-01` header added to `compact-2026-09-04`. Success is a 200 with nothing in `input_transformations`, meaning no thinking block failed the check or was dropped.

**2. One step runs on another model.** A model that can't read a thinking block drops it without any error, so a missing 400 tells you little. Pin a single model that runs the prefix check for the conversation, the compaction request and the follow-up. `claude-fable-5-1` qualifies: Claude Fable 5.1 was the first model to check sent-back thinking against the conversation.

**3. The kept turn has no thinking in it.** With zero thinking blocks to validate, zero can fail. At least one kept turn must hold a thinking block, so count before trusting the result. In the Python SDK, where `second` is the response you keep and `third` is the response to the request after the swap:

```python
thinking_blocks = sum(block.type == "thinking" for block in second.content)
print(f"Thinking blocks in the kept turn: {thinking_blocks}")
print(f"Dropped thinking blocks: {len(third.input_transformations or [])}")
```

A meaningful passing run prints:

```text
Thinking blocks in the kept turn: 1
Dropped thinking blocks: 0
```